Whatever Claude asks for, a food truck's ordering kiosk runs the same routine: it reads the file and sends the text back. Requests to look at the price list work, while requests to change it do nothing.

The text editor tool on the Claude API has a single name but four commands, so the handler has to branch on the command type. In Python, it takes `command` and `path` from `tool_call.input`, where `tool_call` is the `tool_use` block in Claude's response:

```python
def handle_editor_tool(tool_call):
    input_params = tool_call.input
    command = input_params.get("command", "")
    file_path = input_params.get("path", "")

    match command:
        case "view":
            # Read and return file contents
            pass
        case "str_replace":
            # Replace text in file
            pass
        case "create":
            # Create new file
            pass
        case "insert":
            # Insert text at location
            pass
```

The kiosk's existing routine belongs under `"view"`. The other three branches need code that replaces text, creates a file and inserts text.